**We have services in several languages. What is the Claude SDK tool runner method called in each?**

The tool runner, which runs the tool-calling loop against the Claude API for you, sits under the beta messages namespace, and its name follows each language's conventions:

| Language | Call |
| --- | --- |
| Python | `client.beta.messages.tool_runner()` |
| TypeScript | `client.beta.messages.toolRunner()` |
| Java | `client.beta().messages().toolRunner()` |
| PHP | `$client->beta->messages->toolRunner()` |
| C# | `client.Beta.Messages.ToolRunner()` |
| Go | `client.Beta.Messages.NewToolRunner()` |

Note the `beta` segment in all six paths. Go's method has a `New` prefix, and Java reaches the namespace through the method calls `beta()` and `messages()`. You pass the runner your tools, defined as functions, and retrieve the final message after the loop completes.